**A progress checklist before the work begins**

An e-discovery product wants to show a title and a list of steps as soon as its agent launches a large background review. The developer considered parsing the agent's chat text for a plan.

Claude Managed Agents (beta) delivers this as data. When the agent starts a workflow run, an execution of a program it wrote to run many agents, `workflow_run.created` arrives with the run's ID, `name`, `description`, and `phases`, the named stages the workflow declares. An excerpt:

```json
{
  "type": "workflow_run.created",
  "workflow_run_id": "wrun_01J8XkN5uT3vHpLqRfWdY2",
  "name": "Find change-of-control clauses",
  "description": "Reads each contract and lists those that have the clause.",
  "phases": [
    {
      "id": "wrph_01Kd3a1f3",
      "name": "Read the contracts",
      "description": "Reads each contract for the clause."
    }
  ]
}
```

Each phase has an `id`, a `name`, and a `description`. On this event, track the run as open, display its `name`, and measure progress against `phases`.